# Joining as an Attendee Versus Starting as a Host: macOS Meeting SDK Variables Compared

The macOS Meeting SDK environment variables reference in the Zoom plugin (a partner-built Claude plugin in Anthropic's knowledge-work-plugins repository) marks each variable with the situation in which it is needed. Four of its variables describe the meeting and the participant, and they show how an attendee joining differs from a host starting.

| Variable | Attendee joins | Host starts | Where the value comes from |
| --- | --- | --- | --- |
| `ZOOM_MEETING_NUMBER` | Needed | Needed | Zoom invite, web portal or Meetings API |
| `ZOOM_MEETING_PASSWORD` | Conditional | Conditional | Zoom invite details or Meetings API |
| `ZOOM_ROLE` | `0` | `1` | App business logic |
| `ZOOM_ZAK` | Not listed for joining | Needed | Zoom REST API token flow |

**What the two cases share.** The meeting number identifies the meeting, and the reference labels it "Join/start", so both paths use it. The meeting password holds the passcode and carries the label "Conditional" rather than "Yes".

**Where they part.** `ZOOM_ROLE` is required either way, but its value changes. This variable is the signature role, and the app's own business logic supplies `0` for an attendee or `1` for a host:

```bash
export ZOOM_ROLE="0"   # attendee
```

```bash
export ZOOM_ROLE="1"   # host
```

The other difference is `ZOOM_ZAK`, the host authorization token. Its requirement is given as "Host start". The reference directs developers to the Zoom REST API token flow for this token, while it points to the invite and the Meetings API for the number and the passcode.